**Foundry User** and **Cognitive Services User** are examples of Azure role-based access control (RBAC) roles suited to calling Claude in Microsoft Foundry. They matter when a request returns `403 Forbidden`, because that status can mean the Azure account lacks the necessary permissions. The remedy is to confirm that an appropriate role, such as one of these two, is assigned to the account for the Foundry resource.